A mistyped ticker, a chart that disagrees with the paragraph describing it, or a figure that differs from what the company reported would each fail the pre-publication review of an earnings update. So would faulty estimate or valuation arithmetic, a typo in the company name or a number, or a date that is not current. Catching these is the job of the Accuracy group in Step 15 of the earnings-analysis skill in anthropics/financial-services, which requires an exact match to reported results.